Fatima, an independent app developer, stores her Claude plugins in a GitHub repository that she keeps private. She pastes its address into a dialog in claude.ai and gets a message that access is missing.

She is adding a plugin marketplace, a Git repository that contains plugins, through **Add > Add marketplace** on the plugins page (claude.ai/customize/plugins). Private GitHub repositories are supported, with two requirements. She connects her GitHub account when the dialog asks, and she gives the Claude GitHub App access to that repository.

When access is missing, the dialog says so and shows **Connect GitHub** or **Install the Claude GitHub App**. Fatima selects whichever appears and completes it. Once the marketplace is added, its plugins appear alongside the others. Anthropic's directory checks don't cover plugins added from a marketplace URL, so only trusted sources should be added this way.